Order matters in the `events` array of a Claude Managed Agents Send Events request (beta, `POST /v1/sessions/{session_id}/events`) when system-role context is included. That context goes last, directly behind the `user.message`, `user.tool_result` or `user.custom_tool_result` it belongs with, and a single request cannot hold two such entries. These constraints govern the system message event, `BetaManagedAgentsSystemMessageEventParams`, which works only on models that accept mid-conversation system messages.